**After our admin turned on `allowManagedPermissionRulesOnly`, some permission cards in VS Code lost an option. Is pressing 2 still safe the way it was?**

Be careful with that key. In Claude Code 2.1.331, the VS Code extension shows only Yes and No on a permission card when two things are true: `allowManagedPermissionRulesOnly` is set, and the card would otherwise offer an allow rule. On those cards, key 2 now answers No.

The missing option is the allow rule. Anyone who presses 2 out of habit on such a card will deny the request, so choose Yes when you mean to approve it.